**Q: Which part of checking Claude's output did people feel least sure about in Anthropic's survey?**

Judging completeness scored lowest. In the survey module (n=95) of the September 2026 Anthropic Education Report "How people check Claude's work", Claude Academy participants rated their own confidence on a 5-point scale. The mean for judging completeness was 3.5. Judging correctness came in between at 3.7, and knowing when to verify was highest with a mean of 3.9. These numbers are self-ratings rather than tested skill, and the report treated its structured ratings as descriptive context. They came from a self-selected sample that skewed experienced and technical, so they should not be generalized to AI users broadly.